**When Claude builds an iOS app without asking**

A user of Code in Claude Desktop on 3P (third-party) will not always be prompted when Claude works in the iOS Simulator. Building and launching an app are actions that request permission, but Auto mode hands the decision to a safety check. Auto mode is the default unless `autoModeEnabled` is set to `false`. In Bypass mode no prompt appears, and taps and typing stop prompting after being allowed. These rules govern the simulator tools (macOS 15 or later, with Xcode) that `iosSimulatorEnabled` turns on.